**Q: Our gateway sees a second signature starting with `v1a,` on some MCP webhook deliveries. What is it, and do we have to check it?**

It is the optional server-identity signature from the MCP Events extension (SEP-3415, created 2026-10-05, Final). A server MAY sign deliveries and verification POSTs with an asymmetric ed25519 key, using the Standard Webhooks `v1a,` scheme, appended alongside the usual `v1,` HMAC.

Checking it lets a gateway verify which server sent a delivery, enforce an allowlist of known servers, and keep protection if an HMAC secret leaks. If your endpoint does not enforce server identity, ignore `v1a,` and go on verifying the `v1,` HMAC. If you do check it, the public key must come from an origin you already authenticate, never from the delivery body.